**Dropped clicks in a hotel front-desk assistant**

Guests' late checkouts are keyed into a hotel's desktop software by an agent whose relay carries exactly one command out and one result back. Claude Opus 5.5, using `computer_toolset_20260801` on the Claude API, sometimes replies with a click, a `type` and a `screenshot` together. The relay runs the first and loses the others, and a prompt line asking for one step at a time was the team's stopgap.

Several calls in one turn are normal for the computer use toolset and are called a batch action. For an agent loop that can run only one action per round trip, the request has a switch: inside `tool_choice`, set `disable_parallel_tool_use` to `true`. Claude then returns at most one `tool_use` block for a toolset member (a single action such as `left_click`) in each turn.